Every nine minutes, a scheduled script restarts the comment-moderation pod of a cycling forum. Its author saw `expirationSeconds: 600` on the pod's token and assumed that the app would otherwise hold a dead credential when calling Claude.

The restarts are unnecessary under Workload Identity Federation (WIF), which lets a pod on a self-managed Kubernetes cluster trade its projected service account token for an Anthropic access token. Kubernetes writes a fresh JWT to the mount path and rotates it before `expirationSeconds` elapses. The Anthropic SDK reads the token from disk on every exchange, so it picks up the rotated file, and it refreshes the Anthropic access token automatically.

This behavior depends on the pod's environment. Set `ANTHROPIC_IDENTITY_TOKEN_FILE` to the projected token's path, along with `ANTHROPIC_FEDERATION_RULE_ID`, `ANTHROPIC_ORGANIZATION_ID`, `ANTHROPIC_SERVICE_ACCOUNT_ID` and `ANTHROPIC_WORKSPACE_ID` (required when the rule covers multiple workspaces). The restart script can then be deleted.